A public library wants its catalog helper to feel live from start to finish: patrons should see Claude's reply as it is written, and the shelf searches that Claude requests should not show up late in one lump.

In the Claude API TypeScript SDK this takes two settings in two places. The tool runner, the helper at `client.beta.messages.toolRunner` that runs tools across turns, gets `stream: true`. The tool itself gets `eager_input_streaming: true`; without it the API buffers each input parameter, and `input_json_delta` events land in a single burst at the end.

```typescript
const findBook = betaZodTool({
  name: "find_book",
  description: "Find a book's shelf by title",
  inputSchema: z.object({ title: z.string() }),
  run: async ({ title }) => `${title}: shelf B4`,
  eager_input_streaming: true,
});

const runner = client.beta.messages.toolRunner({
  model: "claude-opus-5-6",
  max_tokens: 64000,
  tools: [findBook],
  messages: [{ role: "user", content: "Where is Middlemarch?" }],
  stream: true,
});
```

The option form shown needs `@anthropic-ai/sdk` 0.136.0 or later. Older releases spread the flag: `{ ...betaZodTool({...}), eager_input_streaming: true }`.